**From `in_progress` to `ended` in the Message Batches API**

A freshly submitted Claude message batch is not finished at the moment it is created, because the Message Batches API works through its Messages requests asynchronously. In the example run of the Claude Cookbook's batch processing tutorial (October 8, 2024, Python SDK), the new batch reported `in_progress`. Once all of its requests had been handled, it reported `ended` instead. Both values appear in the batch object's `processing_status` field, read in Python as `response.processing_status` on the object that creation returns.